A boutique owner tells her assistant that a line of linen shirts is lagging and she wants it cleared. Her fear is a reflexive deep cut that gives away more than the problem calls for.

The merchant agent's pricing-promotions skill in Anthropic's anthropics/commerce-agents repository tells Claude to anchor on the operator's stated goal, whether that is to clear a slow line, lift margin, hold volume or fill particular dates, and to propose the smallest move that plausibly meets it. The effect is stated as an expectation, drawn from `demand_signal` (a field returned by `get_pricing_context`) or from the pace figures. The skill also says to offer the options that are not a cut first when they fit: a shorter window, a narrower scope, or holding the price where it is. The owner may see those choices ahead of any reduction.